Warehouse technicians use a tablet app, built on the Claude API, to ask why a conveyor has stopped. The answer streams onto the screen, beginning with background on the fault code, and the instruction to reset a sensor arrives at the very end. Technicians stand waiting for the one line that they need.

The order of content is part of the output shape, the form that the prompt asks Claude's answer to take. Claude writes output tokens one at a time, so whatever comes first in the shape reaches the reader first. Putting what the user acts on at the top makes the earliest tokens useful. The developer rewrites the prompt:

```
Line 1: the action to take now.
After that: the likely cause and any background.
```

A technician can start the reset while the explanation is still being written. The developer checks the reordered answers on an eval before shipping.